A greeting-card shop nearly printed a birthday verse that broke off in the middle of a rhyme. Its Rust tool orders verses in bulk from `claude-opus-5-6` and sends anything marked successful straight to the layout queue.

In the Message Batches API on Claude Platform, `MessageBatchResult::Succeeded` does not promise a complete answer, since the message may have been refused or cut off. The message's `stop_reason` says why generation stopped. With the Anthropic Rust SDK, the tool should accept `result.message.text()` as finished only when that reason is `Some(StopReason::EndTurn)`:

```rust
use anthropic::types::messages::StopReason;

if let MessageBatchResult::Succeeded(result) = line.result {
    match &result.message.stop_reason {
        Some(StopReason::EndTurn) => println!("{}", result.message.text()),
        other => eprintln!("Stopped: {other:?}"), // such as refused or cut off
    }
}
```

Here `line` is one result line from `batches.results(&batch.id)`. Verses that land in the second arm stay out of the print queue.